Before adapting the re:Invent 2025 long-horizon coding agent demo, a software architect wants to know which file to open first and which AWS services the running agent leans on.

In the archived anthropics/riv2025-long-horizon-coding-agent-demo repository, the Bedrock AgentCore Runtime runs an ARM64 Docker container; ARM64 is required because AgentCore uses Graviton. Inside the container, `bedrock_entrypoint.py` comes first and leads to `claude_code.py`. The architecture diagram in the Developer Onboarding Guide places three modules beneath that file: `security.py`, `git_manager.py` and `github_integration`.

Four AWS services support the container. Secrets Manager holds the GitHub token and other secrets, SSM Parameters coordinate state, and ECR stores the image. CloudWatch Logs receives log output via OTEL/ADOT, meaning OpenTelemetry and the AWS Distro for OpenTelemetry.